**Auto mode turns all fail but Manual mode works**

Suppose each turn in Auto mode fails in Claude Desktop on third-party (3P), and the error text says nothing about Auto mode or the **Server-side Auto mode checks** setting. Start a new Code session in **Manual** mode as a test. If it works, the cause is that the LLM gateway or its provider refuses requests asking for the provider's Auto mode review. Don't expect a fallback, because errors of this kind do not make the built-in safety check take over.